**A finished course with no finish date**

Claude Academy doesn't always know the date on which a member completed a course. In that case the Admin API returns the enrollment with a `status.type` of `completed` and a `null` completion time, so a missing date doesn't mean the course is unfinished. An `enrolled`, `in_progress` or `withdrawn` enrollment differs: it has no completion time field at all. Test the status first, then read the date from `status.completed_at`.